**Using the PowerShell tool on Windows, Linux, and macOS**

Windows users of Claude Code were receiving the PowerShell tool gradually when version 2.1.111 came out on April 16, 2026, since the rollout was progressive. Anyone on Windows who wanted to join or stay out could do so with the `CLAUDE_CODE_USE_POWERSHELL_TOOL` variable. Linux and macOS users could turn the tool on too, by setting `CLAUDE_CODE_USE_POWERSHELL_TOOL=1`, but that route required the `pwsh` executable to be available on PATH.